**Unsandboxed activity on an SSH host in Claude Desktop**

When Claude runs a command in the terminal of a Claude Desktop SSH remote session, where Claude Code works on the remote host, that command executes outside the sandbox. The same holds for `!` commands, for hooks, and for MCP servers that live on the host. The person behind the SSH account is also beyond the reach of this protection, as are settings stored in the account or in a repository. All of this stays true after an admin sets `sshHostSandboxUnavailable` to `refuse`, the option that blocks sessions on hosts where the policy's sandbox can't start.